A cloud administrator at a game studio wants a trust rule that admits Claude from any of the studio's Slack channels and from no other company. He has been trying to guess the right pattern from log lines.

Claude Tag's Federated agent access displays the value for him. The **Connect a gateway**, **Connect an AWS role**, **Connect a Google Cloud identity**, and **Connect an authorization server** dialogs show the organization's **Subject prefix**:

```text
wimse://identity.anthropic.com/org/<your organization ID>/agent/
```

The subject is the `sub` claim of Claude's identity token, and every one of the organization's agents has a subject that starts with this prefix. A rule on the prefix therefore covers all of them. For a narrower rule, a channel's full subject is on that channel's **Advanced** tab in the console, though some subjects belong to an agent that several channels share.